**Which models can hand back a credit after a refusal?**

A language-learning company runs a different Claude model behind each feature: conversation practice, essay feedback and quiz generation. Its engineers want one shared routine that retries refused requests on another model and claims credit for the first attempt. They first need to know which models qualify.

The feature is fallback credit redemption on Claude Platform, in beta under the header `fallback-credit-2026-07-01`. It supports ten models:

- claude-fable-5-2, claude-fable-5-1 and claude-fable-5
- claude-mythos-5-2 and claude-mythos-5-1
- claude-opus-5-6, claude-opus-5-5 and claude-opus-5
- claude-sonnet-5-6 and claude-sonnet-5-5

Model support is one condition for a refusal to carry a value in `stop_details.fallback_credit_token`, the token that the retry redeems. If the model doesn't support fallback credit, the field is `null`. A supported model can also return `null` when another condition fails, so the routine should read the field each time.